The appointed actuary asks Rafael why reserves jumped this quarter, and Rafael can't yet say how much is real and how much is a spreadsheet error.

A review conversation in Claude Cowork can sort the two. In Claude Academy's Personal Auto BI example, the prompt asks for "sheet refs, what's broken, what's just a movement to explain," and Claude's brief lists them separately with exact cells. Three items were formula issues to fix: a hard-coded 0.987 development factor at Triangles!K47, a cell at Roll-forward!E22 pulling from the wrong accident-year column, and BF Method!D38 still using a 1.012 tail factor after the input was updated to 1.015. One item was a real movement: IBNR up $9.6M (+12%), which needed only narrative in the filing. Rafael can ask for the same split and check each cell before signing off.